`FROM ${IMAGE}` sets the base of a Claude Enterprise MCP tunnel image rebuilt for a forward proxy, and that base is Anthropic's published image at the digest you verified. The value arrives through `--build-arg`, with one reference for each image:

```
--build-arg IMAGE=us-docker.pkg.dev/anthropic-public-registry/images/tunnel-gateway@<gateway-digest>
--build-arg IMAGE=us-docker.pkg.dev/anthropic-public-registry/images/tunnel-client@<client-digest>
```

The image that comes out of the build has no signature from Anthropic. You are responsible for keeping it current.